The retiring-keys setting, `store.credentials_encryption_keys_retiring`, lists earlier encryption keys that a self-hosted Claude Managed Agents server can still use for decryption during a key rotation. It has no default, applies only with `store.backend: postgres`, and needs `store.credentials_encryption_key`, the key that encrypts stored credentials. Because it is environment only, provide it as `CMA_STORE__CREDENTIALS_ENCRYPTION_KEYS_RETIRING`. A server whose settings file contains this key doesn't start.